**What Google's permission wording means for the Claude sidebar**

Reading and editing the single open file is covered by "View and manage documents, spreadsheets, or presentations that this application has been installed in", a boundary Google enforces unless the Sheets permission for native Google charts is granted. Showing the sidebar is covered by "Display and run third-party web content in prompts and sidebars inside Google applications". Those two are what the Claude for Google Workspace beta requires. Its requests leave out Gmail, Calendar, your contacts, other kinds of files in Drive, and the ability to make network requests from the file.